**Starting a Claude Cowork audit-prep task**

Claude Cowork audit document preparation begins with downloading Claude Desktop and starting a new task. The user then supplies the documents in one of two ways: by giving Claude access to the folder that contains the audit documents, or by using the + button to add individual files. The audit scope or control framework should be included as well, so that Claude can categorize the documents against it.